Changing a single setting, such as risk posture, escalation contacts or a playbook position, does not require going through the full cold-start interview again in the Commercial Legal plugin for Claude. The plugin offers a guided way to alter one part of the commercial contracts practice profile at a time. That guided route is the component named customize.